**Stability boundaries and explicit breakpoints**

A stability boundary is a point in a prompt where content that changes at one rate gives way to content that changes at another. A Claude API prompt with tool definitions that never change, context refreshed daily and a conversation that changes every turn has several of them. Automatic caching (top-level `cache_control`) places exactly one breakpoint, so it cannot mark them all. Explicit `cache_control` markers on content blocks are required, within the limit of 4 breakpoint slots per request.